**Decision guide: is this the right first AI pilot?**

The following questions apply the selection advice in Anthropic's enterprise AI transformation guide for life sciences. Scientific documentation serves as the test case.

**Does the project serve both the business and the science?** The guide says pilots should align with business objectives and with scientific priorities. The target is the work where AI delivers the most value while risk to patient safety and compliance remains low.

**Is it a lower-risk, high-value application?** If the candidate is complex scientific decision support, the guide's advice is to come to it later. Life sciences, the guide argues, differs from industries that tolerate "move fast and break things" and calls for a measured approach, in which lower-risk, high-value work builds capability and trust first.

**Does it leave scientific judgment intact, and can it start small?** Documentation meets both tests. The guide calls tools that convert research data, study protocols and clinical findings into structured documents, ranging from regulatory submissions to research reports, an ideal first investment. Scientific writing speeds existing workflows without altering scientific judgment, and a small team can begin it. Done well, the guide says, such a pilot shows quick ROI (return on investment), eases researcher burnout, and gives time back to actual science.

**Will other teams see uses of their own in it?** Momentum from a successful pilot is not enough to scale adoption, according to the guide, so the design should expose possibilities outside the pilot's immediate scope. In its examples, success with literature synthesis in research leads clinical teams to picture documentation uses, and adverse-event pattern detection in drug safety leads regulatory affairs to picture faster submission preparation.